A batch ID, read as `batch.id` from the return value of `client.messages.batches.create`, is the argument for the later calls that act on that Message Batch in the Claude Ruby SDK: `retrieve`, `results_streaming` and `cancel` all take it.

```ruby
batch = client.messages.batches.create(requests: requests)
saved_id = batch.id

client.messages.batches.retrieve(saved_id)
client.messages.batches.results_streaming(saved_id)
client.messages.batches.cancel(saved_id)
```

The last three lines show the call shapes, not a sequence to run. Store the ID once the batch is created, because processing can take up to 24 hours.